# Fixing a rejected plugin zip on claude.ai

Marcus compressed his whole project directory and uploaded it to claude.ai as a plugin. The upload failed with this message:

```
plugin.json must be at .claude-plugin/plugin.json at the zip root (or inside a single top-level directory)
```

`plugin.json` is the plugin's manifest, the file that identifies it to every Claude app. The error has two possible causes: the manifest sits more than one folder deep in the archive, or other files lie beside the plugin folder.

claude.ai accepts two archive shapes. The zip can contain the plugin folder as its single top-level entry, for example `expense-reports/.claude-plugin/plugin.json`, or it can contain the folder's contents directly, with `.claude-plugin/plugin.json` at the root. Marcus rebuilds the zip in either shape, leaves out stray files, and uploads it again through **Add > Upload plugin**.